For some organizations, a Claude Tag API request removes a Slack channel although Claude is on in it, with no `slack_channel_enabled` error standing in the way. These are organizations that have no means of turning Claude off through the API, so the usual requirement that Claude be off doesn't apply to them. What defines the group is a restricted compliance configuration, of which zero data retention is one example. The API is in beta and open only to Claude Enterprise organizations.